**Organization in the Data retention page's dropdown menu**

**Organization** is the choice in the dropdown menu at the top of the Claude Console's Data retention page that brings up **Encryption keys** when that area isn't visible. **Encryption keys** is where an Organization Admin on Claude Platform adds and verifies a customer-managed encryption key (CMEK), such as one stored in Azure Key Vault. Its direct address is `https://platform.claude.com/data-controls/retention#encryption-keys`.